**A colleague chimes in on your thread**

Sofia, an event planner, let Claude use a connector from her own claude.ai account for a task she started in a Slack channel. Midway through, her colleague Ben replies in the thread and asks Claude to pull a different document. Sofia wonders whether Ben is now working through her account.

He isn't. When Claude Tag uses a person's personal connectors for a task in a channel, requests other people make to Claude in that task's thread run with the channel's own access, meaning the access an admin applied to the channel. Ben's request doesn't use Sofia's connectors.

For her task, Claude is designed to take direction from Sofia. It treats what other people post in the thread as information for the task rather than as instructions, so a venue detail from Ben serves as input while the direction stays with her.